**Q: Before resending history, my helper keeps only `text` and `tool_use` blocks from assistant turns. Still fine on Claude Opus 5.6?**

No, remove that filter. When you resend a conversation to Claude Opus 5.6 through the Messages API, every `thinking` block has to go back in the position where you received it. That includes blocks that are empty, which is how `thinking` blocks arrive by default. It also includes progress updates, the `thinking` blocks that hold text between tool calls. Moving blocks is as much of a problem as removing them: when you return tool results, edited, reordered, or partly dropped thinking blocks return a 400 error. Echo each assistant message exactly as the API returned it.